**Q: My philosophy is pin it and forget it. Will the code execution tool version I choose today keep working with future Claude models?**

There's no guarantee of that. Older versions of Claude's code execution tool may not stay compatible with newer models, so a pinned type string deserves another look each time you adopt a new model. At that point, recheck which tool versions are current and what API support exists, and prefer the newest version your integration can handle. The current ones are `code_execution_20250825`, `code_execution_20260120` and `code_execution_20260521`.

If your pin is the older `code_execution_20250522`, which supports Python only, Anthropic documents an upgrade path for migrating from it to the latest tool version.